AWS STS takes part in calls to Claude Platform on AWS, whichever way the caller authenticates. The platform's gateway calls STS as the requesting principal, obtains a JWT (a web identity token), and forwards it to Anthropic. Because the STS call runs under the caller's own identity, the caller must be permitted `sts:GetWebIdentityToken` and `sts:TagGetWebIdentityToken`. The requirement is the same for principals that sign with SigV4 and for those that use an API key.